**`/add-dir` on a subdirectory in Claude Code**

`/add-dir`, when run in Claude Code on a subdirectory of the working directory, does one job: it loads that subdirectory's skills, commands, and agents. It grants no new file access, because a subdirectory of the working directory is already accessible. Before loading anything, Claude Code resolves any symlinks to find the directory's real location and confirms that this location is inside the working directory.

```text
/add-dir packages/app
```